**Grading the whole session in a Claude Code plugin eval**

Checking what happened during a run, rather than just the final reply, calls for the session as line-by-line JSON messages, which graders get from the value `trace`. The grader type affects coverage. With `focus: trace`, an `llm` judge is shown the first 12 and last 12 messages, so the middle of a long session is out of its view; with `target: trace`, a `regex` grader searches them all. Because JSON escaping applies to quotes and newlines, a quote appears as `\"`, and the pattern must match that form. `claude plugin eval` needs v2.1.269 or later.